# Before and after: cleaning up a trace turn that produces a landing page

An eval built with the claude-api skill tests a Claude app that writes HTML landing pages. The first runner recorded each page three ways: as a fenced `html` block in the reply, as a screenshot saved to a separate file, and as an attachment.

**What went wrong before.** The developer expected the "> Render" toggle that the full viewer adds automatically to fenced `html`, `svg` and `json` blocks in an assistant turn's `content`. It never appeared, because the viewer suppresses that toggle on any turn that already carries attachments. The screenshot merely duplicated the page.

**After.** One artifact occupies one slot, `Turn.attachments`, which is the single source:

```json
{"role":"assistant","content":"...","attachments":[{"kind":"html","ref":"baseline/out/case_8.html"}]}
```

The screenshot step is deleted, and nothing relies on the fenced block. The runner's job ends once the slot is filled, since the full viewer ships with rendering for input PDFs and images, computer-use screenshots, generated HTML, SVG and plots, and files that the model wrote.

**What the full viewer does with each kind.**

| `kind` | Display |
|---|---|
| `image`, `svg` | inline |
| `html` | sandboxed, scrollable iframe |
| `pdf` | the browser's native viewer |
| `json`, `text` | `<pre>` block |

Every one of these has a Hide/Show toggle. The landing page therefore shows up in a scrollable iframe on the turn that produced it.

**One limit.** All of this applies to the full viewer only. The lite report renders no artifacts. It links the trace file, and the reviewer opens `baseline/out/case_8.html` directly, resolving the path from the flow root.